Can a prompt be placed in the cache ahead of time by counting its tokens? It can't. Claude caches a prompt only when a message is really created, so a counting call stores nothing, even when the payload carries `cache_control` blocks. The token counting endpoint (`messages/count_tokens`) accepts those prompt caching blocks, but the number it returns is an estimate calculated with no caching logic involved.